A user who wants Claude connected to their applications, so that workflows can be built and automated, will find a plugin for that purpose in the Claude marketplace on claude.com. The plugin appears there under the tagline "Automate 700+ apps & workflows with governance", and its name is Tray.ai.